Two chores come up when Claude API calls are made through `curl`: composing the JSON request body by hand, and getting a file's contents into one of its string fields. A terminal user can replace the first chore with typed flags or with YAML sent on stdin, and the second with an `@path` reference, which inlines the file's contents into the field. Both conveniences belong to `ant`, the Claude API's CLI.